The Firecrawl plugin for Claude Code supports self-hosted Firecrawl instances. Its marketplace listing says this support comes through custom API endpoint configuration. Firecrawl is a plugin that brings web scraping, crawling and search into Claude Code, with commands for scraping single pages, crawling entire sites, mapping URLs and searching the web.